**Q: Need an agent that gives a yes/no verdict against rules. Which plugin-dev template, and what steps?**

Pattern 3, the validation agent template in plugin-dev's system-prompt-design.md reference from Anthropic's claude-plugins-official repository, is built for this. It casts the agent as "an expert [domain] validator" whose responsibilities include a clear pass/fail determination. The process has six steps:

1. **Load Criteria**: the agent learns the validation requirements.
2. **Scan Target**: it reads what needs validation.
3. **Check Rules**: it applies a validation method for each rule.
4. **Collect Violations**: it documents each failure with details.
5. **Assess Severity**: it categorizes the issues.
6. **Determine Result**: it passes the target only if the criteria are met.